A failed feedback submission in the TRES Finance plugin for Claude Code leads to the error from the TRES MCP tool `save_ai_conversation_feedback` being shown to the user, with two suggestions: confirm that the TRES API token is valid, and retry, because the problem may be transient. A successful one ends with thanks and a note that the team will review the feedback, plus, for bugs or blockers only, advice to contact the team directly too if the matter is urgent. Both outcomes are scripted for Claude in the `tres-request-skill-update` skill.